When a person wants Claude Cowork to keep a certain tone, format output a certain way, consult particular sources first or stick to set conventions, they write those preferences down as standing rules called Instructions. Up to three layers can be in effect. Two of them belong to the user, namely Instructions for Claude for all tasks and Project instructions for a single Project. The third, Organization instructions, may come from an organization owner on a Team or Enterprise plan.